# Questions and answers: why Satispay chose Claude Code

*Had Satispay tried AI coding tools before?*
Yes. Anthropic's case study of the Italian payment network says that earlier experiments with autocomplete-style tools stayed in pockets and never addressed what its engineers lacked. CTO Fabio Rapposelli described that gap: "A junior engineer facing an unfamiliar service needs help understanding the system, not help finishing a line of code."

*How was the choice made?*
Through a structured evaluation lasting 30 days in mid-2025. Claude Code and another AI coding tool were both used on real tickets across Satispay's Java and Spring services.

*What did the rubric measure?*
It covered code generation quality, refactoring, adherence to internal patterns, multi-file context understanding, test generation and documentation.

*Did Claude win everything?*
No. IDE integration was the one exception; on every other dimension Claude came out ahead.

*What did the CTO single out?*
Rapposelli said, "Claude Code's output, both the code it wrote and the reviews it produced, was considered best across the board." He added that "Claude's reviews caught real issues, with real explanations, at a quality our engineers recognized as genuinely useful."

*How did engineers use it afterward?*
They wrote new code, modified existing services, navigated unfamiliar parts of the codebase, and ran a Claude review pass ahead of human review.

*Which models could they use, and who paid attention to cost?*
Engineers picked Opus or Sonnet according to the task and had full access to the 1M-token context window. Because Satispay managed spend at the budget level rather than per seat, nobody had to stop mid-task to justify a more capable model.